**Q: The browser sign-in for my Zoom App finishes, but now the user is stuck on a web page. How do I get them into the app inside Zoom?**

Request a deeplink, a URL that opens your app in the Zoom client, and redirect the user to it. The Zoom Apps SDK OAuth reference in the partner-built Zoom plugin, part of Anthropic's knowledge-work-plugins repository, does this after web-based OAuth with a POST whose body is `{ action: '' }` and whose `Authorization` header carries the access token as a Bearer token:

```javascript
const response = await axios.post('https://api.zoom.us/v2/zoomapp/deeplink',
  { action: '' },
  { headers: { 'Authorization': `Bearer ${accessToken}` } }
);

const { deeplink } = response.data;
```